A user may have a preferred way of working, a vocabulary of recurring terms and concepts, a set of situations that come up regularly, or general wishes about how communication should go. All four are suitable things to tell Claude once at the account level. The place to write them is Instructions for Claude, whose contents are applied to every conversation the user has with Claude.